**Q: Ops wants a dependency list for the machine that will run our TypeScript SDK worker for self-hosted sandboxes. It currently has Node 20. Good enough?**

Node 20 is too old. The TypeScript SDK worker for self-hosted Claude Managed Agents (beta) requires Node.js 22 or later. It also needs two binaries, `unzip` and `tar`, available on the `PATH`. Like every worker, it runs on a Linux or macOS host with Bash at exactly `/bin/bash`.

```bash
node --version
command -v unzip tar
```

Those extra binaries are specific to TypeScript. Workers built on the Python SDK or the Go SDK extract archives with their language's standard library, so they need no additional binaries beyond the `/bin/bash` that all workers require. Memory stores, if you attach them, add requirements of their own.